**Sending the complete document when updating default Claude Code managed settings**

An update to the default Claude Code managed settings replaces whatever document was stored before, so the request carries the entire JSON object the organization wants in place, including any existing entries it means to keep. That object goes in the `settings` field of the body sent to `POST /v1/organizations/claude_code/managed_settings/rbac_group_default`. This Claude API endpoint is a beta feature restricted to Claude Enterprise organizations.

```json
{"settings": {"permissions": {"deny": ["Read(./.env)"]}}}
```